**When the Claude Agent SDK is the right choice**

The Claude Agent SDK is the better fit than Claude Managed Agents when you need programmatic control over an agent. That covers four kinds of work: batch and job-shaped agents, internal tools, agents embedded in your own backend, and regulated environments where you have to own the infrastructure. A customer-facing chat product is the contrasting case, where Managed Agents, with its built-in hosting, sessions and UI, deserves the first look.